CAISey, as described by its listing in the Claude marketplace, is "an AI-assisted research and information tool embedded directly into the CAIS platform." The description says two things about it: its role is research and information with AI assistance, and its location is inside the CAIS platform, where alternative investment products are made available to platform users.